**When Claude Code starts my dev server, the command never finishes, and I want Claude to move on to other work in the meantime. A coworker says Ctrl-b handles this. True?**

Your coworker is right. Background commands arrived in Claude Code 1.0.71, and the shortcut given for them is Ctrl-b. Pressing it runs any Bash command in the background so that Claude can keep working. Your situation is one of the cases Anthropic's changelog names: it calls the feature "great for dev servers, tailing logs, etc." The feature is not limited to those two examples, since it applies to any Bash command.